Ahmed supplies packaging to small food makers and wants prospects judged by business size and sector. In HubSpot, those details are blank on nearly every person's record.

According to the lead-triage skill's HubSpot reference, in Anthropic's small-business plugin, this is typical: `industry` and `numemployees` exist on the contact object but are almost never filled in, and the contact's `company` field is usually empty. The populated copies live on the associated company record.

The skill therefore fetches each lead's associated company and reads four fields there: `name` for the real company name, `industry`, `numberofemployees` for exact headcount, and `hs_employee_range` as the fallback when `numberofemployees` is empty. It falls back to the contact-level `industry` and `numemployees` only if there is no associated company at all.